**Q: Response headers for Zoom App security review. Which ones, what values?**

Five, on all responses, according to the Zoom Apps security guide in the partner-built Zoom plugin (`anthropics/knowledge-work-plugins`). The guide calls them the OWASP headers and says that Zoom's security review requires them.

| Header | Value | Purpose |
|---|---|---|
| `Strict-Transport-Security` | `max-age=31536000` | Force HTTPS for 1 year |
| `X-Content-Type-Options` | `nosniff` | Prevent MIME type sniffing |
| `Content-Security-Policy` | `frame-ancestors 'self' zoom.us *.zoom.us` | Allow Zoom to embed the app |
| `Referrer-Policy` | `same-origin` | Limit referrer info |
| `X-Frame-Options` | `ALLOW-FROM zoom.us` | Legacy frame control |

The requirement covers every response that the app sends, so setting the headers on the home page alone does not satisfy it.